Fast mode in the Code part of Claude Desktop on 3P means significantly faster output at equal model quality, at a higher rate. Users get it only through the Claude API, a gateway or Vertex AI, where it covers Claude Fable 5.2 when `inferenceVertexRegion` is `global`, `us` or `eu`. It is withheld from model IDs that end in a date or match no Claude model having fast mode, and from all entries naming the same Claude model unless each enables it. Provided the provider offers it for the model, enable it with `supportsFastMode` in the model's `inferenceModels` entry.